A path from initial planning to measuring new models runs through six course sections. It opens with "Lay the groundwork" and "Give AI the context and goals it needs", continues with "Build good habits for working with AI" and "Learn to work agentically", and finishes with "Find the edge of Claude's evolving capabilities" and "Set benchmarks for the progress that matters to you". This is the outline of AI Fluency for Scientists (beta), a Claude Academy course.